**Q: We're a small data team with nothing built yet, and Anthropic's analytics setup sounds like an awful lot of machinery. What's the minimum worth building first?**

Three things, according to Anthropic's data team in the June 3, 2026 article "How Anthropic enables self-service data analytics with Claude." For a team starting from zero, it says a handful of canonical datasets, a few dozen offline evals and a thin knowledge skill will capture most of the upside. Offline evals are simple question and answer pairs that give a good sense of whether there are critical gaps. Everything else the team describes, including practices such as adversarial review and correction harvesting, was added once those three pieces were built.